Claude's thinking can be streamed incrementally through the Messages API, as text and tool use can. A client that handles stream events itself sees response text arrive in `text_delta` deltas and tool input arrive in `input_json_delta` deltas. For thinking output, the names that the client needs to recognize are `thinking_delta` and `signature_delta`.